**Reading an `/eval-builder classifier` summary**

`/eval-builder classifier`, the public beta Claude Code command for testing a custom Claude Approvals classifier, ends with a summary of results. A shortened example looks like this:

```text
Right       5 of 6 answers (83%), each by more than half of its case's 3 reviews
Wrong       pr-2092 (high, expected risk = low)
```

The `Right` line counts the correct answers and gives a percentage. The `Wrong` line names the pull request that was missed, `pr-2092`, with the answer given (`high`) and the one expected (`low`).